With `client.beta.sessions.events.send`, Python code hands a task to a Claude Managed Agents (beta) session that already exists. The first argument is the session ID, and `events` is a list. A `user.message` event carries a `content` list of blocks, here one `text` block:

```python
client.beta.sessions.events.send(
    session.id,
    events=[
        {
            "type": "user.message",
            "content": [
                {"type": "text", "text": "List the files in the working directory."}
            ],
        },
    ],
)
```

Amazon Bedrock requires changes to most Managed Agents session samples.